For working with instance templates and instance group managers through Claude, six tool names are relevant. Templates come first below, then group managers:

```
list_instance_templates
get_instance_template_basic_info
get_instance_template_properties

get_instance_group_manager_basic_info
list_instance_group_managers
list_managed_instances
```

Each of the six is named with a `get_` or `list_` prefix. They appear in the tool list of Google Compute Engine, an MCP server offered as a plugin on the Claude marketplace.